# Scenario: Allocating Claude Spend After Staff Changes

A finance analyst at an organization on a Claude Enterprise plan allocates September cost to teams using `GET /v1/organizations/analytics/user_cost_report`, the legacy per-user cost report, with a `read:analytics` key. Several people left during the month.

The first pull shows three rows with `actor.deleted` set to true. One person's account was deleted. A second had their membership removed, and a third was deprovisioned through the identity provider. The flag is the same for all three, because it is true for deleted accounts and for anyone who is no longer a member of the organization or its associated organizations. The analyst matches each row by `actor.user_id`, which is still populated for reconciliation.

Names are less uniform. The deleted account reads `"Deleted User"`. This organization has not chosen to hide removed users' names, so the second leaver's real name is visible; had it made that choice, the name would read `"Deleted User"` as well. The third leaver's `email_address` is withheld, and their `name` is null along with it. Elsewhere in the list, a current member has a null name from never setting one, and a system-minted service account appears as `"Claude Security"`. Service accounts show either the service name or null.

The second pull adds `group_by[]=rbac_group_id` to attribute cost to RBAC groups (teams). The team figures add up to more than the first pull. An engineer who belongs to both the platform and security groups has their full usage counted under each, which is how any-membership semantics work, so overlapping group rows can exceed the organization total. Users in no group on a given UTC day fall under the single unassigned row, where `rbac_group_id` is null. For the true total, the analyst relies on the same query run without `group_by[]`.